**What does the TRES-versus-DeBank check actually compare?**

The `tres-asset-balance-validation` skill, part of the TRES Finance plugin for Claude Code, compares token amounts asset by asset for each EVM wallet, setting the figures in TRES Finance against those from DeBank. The comparison includes the underlying tokens of DeFi positions. The skill flags six kinds of result: matches, minor differences, major discrepancies, missing assets, untracked tokens and unmatched positions. These findings go into a discrepancy report delivered as an interactive HTML file and a PDF. Exchange accounts, non-EVM chains and empty wallets are left out of the comparison.